`incident-sitrep` is the skill in the claude-tag-oncall plugin for Claude Tag that posts a sitrep, short for situation report, in a Slack incident channel while the incident is live. The update is brief and meant for late arrivals and people outside the team. It contains a two-sentence TL;DR, the impact, what changed since the last update, what is in progress and who has it, what is needed, the next update time, and one chart.